The clinical-trial-protocol skill in Anthropic's anthropics/healthcare repository lists five training items in protocol Section 10.8, Quality Assurance and Quality Control. All investigators and coordinators attend a site initiation meeting. Protocol training gives detailed coverage of procedures, eligibility, endpoints and safety. Training on the electronic case report form (eCRF) covers the electronic data capture system. ICH-GCP (good clinical practice) training is required for all study staff. The last item is training on administering the intervention, especially for devices.